**A Windows device loses its Claude Desktop settings after a policy push**

If Claude Desktop on Windows stops using its connection and the other settings it had from a bootstrap server, the Enterprise Admin Console, or the in-app configuration window, check the machine policy in `HKLM`. This happens when every key in that policy is unknown to the version installed on the device. With at least one recognized key in the same policy, the unknown key is simply ignored. Updating the app ahead of the policy change avoids the problem.